AI/ML maturity is the dimension of the readiness matrix in Anthropic's Enterprise AI Transformation Guide that reflects an organization's experience with AI and machine learning (ML). At 1-2, "Building foundation," the organization has no AI experience and its work is exploratory. At 3-4, "Growing capability," initial ML models are in production. At 5-6, "Transformation ready," multiple AI applications have been deployed.